A security engineer, Arjun, returns from leave to find that his Claude Security scan project now belongs to a colleague. He never handed it over, and he wonders how anyone else was able to.

The `claude_security_scan_project_ownership_transferred` activity in the Claude Compliance API feed (`GET /v1/compliance/activities`) answers that through `access_via`, which says how the actor was authorized:

- `"owner"`: the scan project's owner before the transfer.
- `"organization_admin"`: an administrator of the organization's security scanning.
- `"organization_capability"`: one of the organization's all-projects capabilities, such as "Manage all projects", which apply to every project in their workspace.
- `"unspecified"`.

The field is absent when no project relationship was involved. This list is shorter than the one on `claude_security_scan_project_asset_updated`, the activity for changed repository scan settings: ownership transfers have no "member" or "organization_share" value.